A mobile game studio's audio programmers work in their own Slack channel, and their lead, Hanna, wants @Claude there to start from the sound engine's codebase instead of the company's usual list of projects. Per the config-guide skill in Anthropic's claude-tag-troubleshoot plugin, an admin does this by setting default GitHub repos on that channel's agent scope, the overlay that applies to exactly one channel. Default repos resolve first-non-empty: an agent scope that sets any repos replaces the parent's list entirely. The override is complete, so if Hanna's team still needs one of the company's default repositories, it has to be listed on the channel's scope as well. Channels that should keep the parent's list leave the field empty, and they inherit it.